An operator starting the day can see order exceptions, slow-moving items, and low stock gathered in one digest. By supplying material, that operator can get listings improved and catalog data corrected. Suggested promotions and price changes stay inside the store's guardrails and come with a preview of margin, while campaign drafts specify budget, placements, and audiences. The Claude for commerce merchant agent, from Anthropic's open-source commerce blueprint, performs these tasks.